**Writing a runbook for swapping the token on our Claude Platform MCP tunnel. What order do the steps go in, and do I need a maintenance window?**

You can do it without interruption. On the tunnel's detail page in the Claude Console, with the admin role:

1. Click **Rotate token**. The current token is invalidated and a new one is issued.
2. Redeploy the tunnel stack with the new value.
3. Let the old connections drain.

The sequence is safe because rotation does not sever cloudflared connections that are already established. They stay up while you roll out the new token. The rotation also gets recorded in your organization's Compliance API activity log. MCP tunnels, which route traffic to MCP servers in your private network, are in research preview.